A busy partner skims only the top of whatever her associates send, and she wants to know what she will see first in a trademark screening memo. For memos produced by `/ip-legal:clearance`, in the ip-legal plugin of Anthropic's claude-for-legal repository, the opening is fixed. Claude prepends the work-product header taken from `## Outputs` in `~/.claude/plugins/config/claude-for-legal/ip-legal/CLAUDE.md`, the plugin's practice profile. Next comes the title, then a disclaimer that a "no obvious conflicts" result means the triage didn't find anything and does not mean the mark is clear, and then a colour-coded triage result with a one-sentence reason.

```markdown
[WORK-PRODUCT HEADER]

# Trademark Clearance — First Pass (NOT AN OPINION)
```

```markdown
**Triage result:** [GREEN / YELLOW / RED — one sentence why]
```

The disclaimer also says that a registered trademark attorney evaluates before anyone adopts, files or invests in the mark.